The `code-standards` skill of the sample `code-quality` plugin (plugin-dev, anthropics/claude-plugins-official) gives a JavaScript error-handling pattern. It wraps an awaited call in try/catch, logs with `logger.error` while passing `sanitize(data)`, `error.message` and `error.stack`, and then throws a specific error type that carries the original error as its cause.

```javascript
async function processData(data) {
  try {
    const result = await transform(data)
    return result
  } catch (error) {
    logger.error('Data processing failed', {
      data: sanitize(data),
      error: error.message,
      stack: error.stack
    })
    throw new DataProcessingError('Failed to process data', { cause: error })
  }
}
```